Claude picks the next tool from Anthropic's side even when a Claude Managed Agents (beta) session uses a self-hosted sandbox, so something on your machines has to carry out bash and file calls and report each result. That program, which you run, is the worker. Serving custom tools is another job it can take. It also syncs the memory stores downloaded to `/mnt/memory/`. Note that memory stores are limited to cloud environment sessions on Claude Platform on AWS and Claude Models on Google Cloud (Anthropic managed).